Two CA certificates are attached to a tunnel during a rotation, and a security analyst wants to tell which registered entry matches the certificate file on her laptop. The `anthropic_beta_tunnel_certificate` resource in the Anthropic Terraform provider exposes two read-only String attributes that help.

The first, `id`, is the unique identifier for the certificate and is prefixed with `tcrt_`; a tunnel's ID has the form `tnl_...` instead. The second, `fingerprint`, is the lowercase hex SHA-256 fingerprint of the certificate's DER encoding. To match the file, she computes SHA-256 over the certificate's DER encoding, writes it in lowercase hex and compares it with `fingerprint`. Both attributes are read-only, so she does not set them in the configuration.